**Questions and answers on the six practices in "The AI investment firm"**

*How widespread is AI among investment firms?*
Anthropic's guide "The AI investment firm" says that most investment firms now use it, and that those getting the most from it organize their work around six best practices.

*What are the six practices?*
1. Record baselines.
2. Test agents on the team's work.
3. Write down methods as skills (sets of instructions that Claude follows much like an employee would).
4. Redesign roles for human-agent work.
5. Have Claude write the code for calculations that must be exact.
6. Switch to a new model once it matches the current one on evals (scored tests built from the team's real work).

*Which new jobs does the fourth practice create?*
The guide gives skill authors, eval owners and agent operators as examples of roles that leading firms add. These firms also expand their existing roles and rethink how junior staff learn the job.

*Why does the guide expect simpler handoffs?*
Its reason is that an agent can take a task through several steps. Handoffs between people, whether inside one team or from one team to another, become simpler as a result.

*What upkeep supports the sixth practice?*
Firms keep their skills current, and they connect Claude to their data providers and internal systems. The guide says they do this so that evals on a newly released model run smoothly.